Someone who has only just installed or added KoalaFix, or who asks how to sign in, connect, set up or begin, has a dedicated skill in the KoalaFix plugin on the Claude marketplace. By the listing's estimate it takes about a minute, in which KoalaFix is connected and its function is demonstrated. This onboarding skill is named "start".